How much does it matter whether a before-output decline is billed? In Anthropic's example for Claude Platform, the answer is $0.08 USD, the price of 20,000 uncached input tokens at $4 per million. With the charge, the declined attempt plus the retry on Claude Opus 4.8 reaches $0.205; without it, the declined attempt is $0 and the sum stays at $0.125. The input is assumed to count the same on both models. That $0.08 is the billed refusal from Claude Opus 5.5.